**What does the closing entry in a matter's history file look like after `/matter-close`?**

The matter-close skill in Anthropic's litigation-legal plugin appends one last entry to the matter's `history.md`, following this template:

```markdown
## [YYYY-MM-DD] — Matter closed: [resolution-type]

**Resolution:** [narrative — what happened, on what terms]
**Final cost:** [amount + structural terms if any]
**vs. initial exposure:** [compare to matter.md intake range]
**Reserve accuracy:** [if applicable]

**Lessons:**
[2-3 sentences — honest retrospective]

**Related doc:** [settlement agreement / final order / etc., if provided]
```

The exposure comparison uses the range recorded in `matter.md` at intake. Reserve accuracy is filled in when it applies, and a related document is listed if one was provided.